Code Intelligence is the label that Anthropic's Stairwell case study gives to one of the cybersecurity company's uses of Claude. Under this heading, Stairwell's team uses Claude for internal code generation and for codebase search. The case study says Claude's large context window, the amount of input it can take in at once, allows the team to search and understand its extensive codebase more effectively.